Extra reps, meaning additional repeats of an eval, cannot see build variance when they all read one generated artifact. The limit matters when hill-climbing a Claude-powered app whose tuned prompt builds what gets scored, such as a synthesized corpus. If scores across rebuilds of an unchanged prompt spread wider than one edit could plausibly move them, two remedies exist. Build each variant K times and compare means pooled over the builds, or move the tuned lever closer to the score.